The Zoho Invoice MCP connector, available as a plugin in the Claude marketplace, exposes four tools. They are `ZohoMCP_executeTool`, `ZohoMCP_getFeatures`, `ZohoMCP_getSchema` and `ZohoMCP_listTools`. Each of the four names begins with the prefix `ZohoMCP_`, followed by a short verb-and-noun name such as `getSchema` or `listTools`.